Six functions were to cover a whole working agent in one Code w/ Claude 2026 workshop, according to its session description. Within them, attendees would define three things on Anthropic's Managed Agents platform (an Agent, an Environment and a Session), stream events and wire up custom tools. The agent to be built and shipped was an incident investigator, and the workshop was called "Ship your first Managed Agent".